Gareth, a head of data science, is preparing a proposal for AI development tools and wants a customer's figure for how much faster a team building machine learning systems has moved.

Altana supplied one in Anthropic's August 20, 2025 announcement of premium seats with Claude Code, its coding agent. Altana is the AI-powered Product Network connecting the global supply chain. Peter Swartz, its Co-founder and Chief Science Officer, said: “Claude Code and Claude have accelerated Altana's development velocity by 2-10x, transforming how we build sophisticated AI/ML systems that facilitate multi-party collaboration on large-scale knowledge graphs of global supply chains.” He also said: “We're taking on significantly more ambitious projects as a result.” Gareth can cite the 2-10x range as Swartz's claim about Altana's own development.